`server-side-fallback-2026-07-01` and `server-side-fallback-2026-06-01` are beta headers that enable fallback credit on four platforms: the Claude API, Claude Platform on AWS, Claude Models on Google Cloud (Anthropic managed) and Microsoft Foundry. Fallback credit is the Messages API beta that reduces the cost of retrying a refused request on another model. Neither header is listed for fallback credit on Amazon Bedrock, Amazon Bedrock (bedrock-runtime) or Claude Models on Google Cloud (Google managed).